A logistics company's route-planning agent hands long jobs to another system. Its developer tracks each reply to Claude with a single "done" flag, which confuses when a reply was sent with what it means.

Async tools on the Claude Messages API (Claude Opus 4.8 and newer) let a slow custom tool call receive more than one result, and those results differ in two separate ways.

- **Timing:** the first result is in the `user` message right after the call. A late result is any later one for the same call.
- **Effect:** a running result has `status: "running"` and leaves the call open. A final result is any other `tool_result` block and ends the call.

The planner's immediate acknowledgement is therefore first and running, a mid-job report is late and running, and the finished route is late and final. An ordinary quick tool's answer is first and final.